**Q: We bumped effort to `xhigh` on a Claude Opus 5.6 agent that uses compaction and left the output cap at 16,000. Is that still enough?**

It isn't. 16,000 is the minimum `max_tokens` for a Claude Opus 5.6 request that can compact, but at `xhigh` or `max` effort the limit should be at least 64,000. Claude Opus 5.6 writes long summaries for compaction (beta), and a low limit can leave a summary cut off or missing.

The relevant request fields, with your compaction setup unchanged:

```json
{
  "model": "claude-opus-5-6",
  "max_tokens": 64000,
  "output_config": { "effort": "xhigh" },
  "messages": [{ "role": "user", "content": "..." }]
}
```

The limit is named `maxTokens` in the Java and PHP SDKs and `MaxTokens` in the C# and Go SDKs.